An open source volunteer wants Claude to look over a friend's pull request, which comes from a fork where the volunteer has admin rights. Her comment draws this reply: "No review was started: manual reviews can only be requested by someone with write access to this repository."

Starting Code Review in Claude Code with an `@claude review` comment takes write, maintain, or admin permission on the repository. For a pull request from a fork, the permission that counts is the one on the base repository, so her rights on the fork don't help. She should ask someone with write access to post the comment instead. Claude can send that reply unless the pull request is the commenter's own, so an author who lacks write access shouldn't count on seeing it.